A gateway alias, or any other model ID that Claude Desktop can't match to a Claude model, produces no dollar figure in usage analytics until an administrator sets a rate for that exact ID. Rates go under **Models** on the **Connection** page of a third-party (Desktop 3P) deployment. The app does the math locally for each conversation and model, with those rates or with Anthropic list prices, and tags the result `managed` or `list`. That tagged US dollar amount is the usage report's estimated cost.